**The `effort` field in a Managed Agents model config**

`effort` is an optional field of the `model` config object, the object form of the `model` parameter on Create Agent (`POST /v1/agents`, Claude Managed Agents, beta header value `managed-agents-2026-04-01`). It sets how hard Claude works on each inference call. Two shapes are accepted: a bare level string, or an object whose `type` holds the level.

```json
{"model": {"id": "claude-opus-5-5", "effort": "high"}}
```

```json
{"model": {"id": "claude-opus-5-5", "effort": {"type": "high"}}}
```